Letting work finish before updating mattered for SSH sessions when Claude Desktop v6.28899.2 shipped on 2026-11-19. A session left running across that update could not get answers to Claude's questions and prompts. Opening it or sending it a message restarted Claude Code, at the cost of the tool call in progress and the background shells. This applied to third-party (3P) deployments where `userPluginMarketplacesEnabled` was off.